Marcus supports a lab with both Linux workstations and Windows PCs. Students report that Claude Code behaves differently from seat to seat, and he suspects some machines have more than one copy while others have none reachable.

One command per platform lists every `claude` binary in PATH, the directories a shell searches for programs. On macOS and Linux:

```bash
which -a claude
```

In Windows PowerShell:

```powershell
where.exe claude
```

The empty cases look different. On macOS and Linux, `claude not found`, a `no claude in` line, or no output at all means no `claude` is on PATH. On Windows, the equivalent is `INFO: Could not find files for the given pattern(s).` Where Marcus finds multiple Claude Code installations, he keeps only one, preferably the native install, and removes the rest.